Consider a text setting on a self-hosted Claude Managed Agents server whose value happens to be all digits, such as 0123. Written bare in the YAML settings file, it may keep the server from starting, or Helm may change it and report nothing. Text that resembles a boolean carries the same risk. The fix for both is quoting, so the digits above are written `"0123"`.